Tom oversees both an immigration docket and a housing docket, and the two need different intake questions. Midway through term he also wants to add a red flag to housing and asks when students would notice.

The legal-clinic plugin in Anthropic's claude-for-legal repository lets a supervisor have multiple guides, one per practice area, so Tom can keep one for immigration and one for housing. He can change a guide in two ways. One is to edit the markdown file directly. The other is to re-run the command to revise a section:

```
/legal-clinic:build-guide
```

Student-facing skills read the guide before producing output. Students therefore see Tom's new red flag the next time they run a clinic command for housing, the practice area that guide covers.